Three kinds of message parameter exist in the Claude Messages API, named for the user, the assistant and the system. Their types are `UserMessageParam`, `AssistantMessageParam` and `SystemMessageParam`. The API reference groups all three under a single union, so any one of them counts as a valid value of the type called `MessageParam`.